A university's course-picker bot sends the whole course catalog along with every student question. The developer has an afternoon to reduce the cost of that repeated text and would rather not restructure the prompt or decide by hand which pieces to mark.

Automatic caching is the simplest way to turn on prompt caching, the Claude API feature that makes repeated context cheaper on later requests. In the Python SDK, `cache_control={"type": "ephemeral"}` is passed as a top-level argument of `client.messages.create(...)`, alongside `model`, `max_tokens`, `system` and `messages`. The last cacheable block of the request is then cached.

```python
response = client.messages.create(
    model="claude-opus-5-6",
    max_tokens=16000,
    cache_control={"type": "ephemeral"},
    system=course_catalog_text,
    messages=[{"role": "user", "content": "Which courses cover statistics?"}]
)
```

The `system` string and the messages keep their existing shape. The first call still costs full price, and subsequent calls are cheaper for the cached portion, at a rate that depends on the model.